**A cloud brand in the name does not settle who processes the data**

Seeing AWS, Google Cloud, or Microsoft in the name of a Claude offering does not mean that the cloud company is the data processor. Anthropic holds that role on three offerings with such names as well as on its first-party API, which makes four platforms in all. They are Claude in Microsoft Foundry, Claude Models on Google Cloud (Anthropic managed), Claude Platform on AWS, and the Claude API (`api.anthropic.com`).